**`store_session_state_ssm()` and the missing `ssm:PutParameter`**

`store_session_state_ssm()`, a function in `bedrock_entrypoint.py` of `anthropics/riv2025-long-horizon-coding-agent-demo`, silently failed in the documented deployment because the CDK-generated policies included no `ssm:PutParameter` permission. The SSM parameters `/claude-code/session-id` and `/claude-code/current-issue` were therefore never written. LEARNINGS.md notes that this does not break the agent itself, but it eliminates the health-check signal that the issue-poller relies on to detect stale sessions.